**A brand-new key with no history**

A pest-control company has just issued a fresh key for its release job, and the very first upload of a treatment-log plugin times out. The developer cannot tell whether the newest version came from that job.

The usual test in the Plugins API on Claude Platform is `created_by`: an `api_actor` with your key's `api_key_id`. That ID can be read on an earlier upload from the same key, and here no known one exists. The test is also too weak when multiple runs share a key.

In both situations, add a second comparison. Read the candidate version's `release_notes` and check it against the value that the job sent, which should be different for every build. If the field is `null`, or the answer stays uncertain for another reason, count the version as not yours.